**Q: First time building an MCP App for Claude. The tool runs, the call is right there in the conversation, and underneath it there's nothing at all. What should I suspect first?**

You have hit the problem that MCP App developers run into more than any other: a visible tool call with an invisible app below it. Two causes explain most cases.

The first is a missing `app.connect()` call. That call is how the app opens communication with Claude Desktop (React apps use the `useApp()` hook for this). The second is an iframe whose height is zero, which leaves the app with no visible area.

Check both before looking elsewhere: confirm that your code connects, then confirm that your root element has explicit dimensions or content that gives it height.